At a public library, a catalog assistant resends refused requests to a fallback Claude model along with a fallback credit token, which credits what the first model read from its cache (beta, header `fallback-credit-2026-07-01`). One retry returns a 400, and the developer spends an hour inspecting the token for damage.

The start of the error message would have settled it. Every token error on the Claude API begins with `fallback_credit_token:`. A 400 that lacks this prefix is the fallback model's own validation of the request, so the token is the wrong place to look.

Token errors are 400 `invalid_request_error` responses unless stated otherwise for a specific error. One such exception is `fallback_credit_token: redemption temporarily unavailable`, a 529 `overloaded_error`, which calls for sending the same request and token again within the 5 minutes.